**So our tutoring app on Claude Sonnet 4.6 has been on adaptive thinking for a bit, and honestly we liked the old behavior where it reasoned at the start of every turn. What does reversing the change actually involve?**

Put the thinking budget back. Both Claude Sonnet 4.6 and Claude Opus 4.6 still accept extended thinking, the mode in which `thinking.type` is `"enabled"` and `budget_tokens` fixes the thinking budget. Restore those settings between turns of the conversation, and expect the first request afterward to miss the prompt cache. Extended thinking is deprecated on these two models even though requests using it work. The reversal also won't carry over to a newer model: Claude 4.7 and later reject `"enabled"` with a 400 error, so no rollback exists there.